A Claude Code user in vim mode who has left INSERT will find that `Space` acts as a command and records nothing. The transcript viewer behaves similarly, using that key to page through the conversation. Voice dictation responds to a held or tapped `Space` only in places where a space would be typed into the prompt. Dictating outside INSERT, or from the transcript viewer in hold mode, takes rebinding the dictation key to a modifier combination such as `meta+k`.